`refresh_token_expires_in` gives the lifetime of the new refresh token in a Linked billing refresh response (Claude Platform OAuth, beta), and `expires_in` does the same for the customer's new OAuth access token. Add each value to the time at which you sent the refresh, and store the results as expiry times. In this Python excerpt, `issued_at` is captured just before the `request` is posted to the token endpoint:

```python
issued_at = int(time.time())
response = httpx2.post(TOKEN_URL, json=request, timeout=REQUEST_TIMEOUT)
body = response.json()
expires_at = issued_at + body["expires_in"]
refresh_expires_at = issued_at + body["refresh_token_expires_in"]
```